A saved connection in Claude Desktop on Windows is the user's entry for an SSH remote session host, and changing it doesn't switch the host from the built-in SSH client to the OpenSSH client. Editing the saved connection leaves the host on the built-in client. Removing the connection and adding it again at the same address has no effect on the client either. On a device with a usable OpenSSH client, the setting that moves hosts is `sshTransport` with the value `system-openssh`.